If agent sessions on Anthropic's service run in only some of an organization's workspaces, the cause can be EFS ZDR (the beta Enterprise Frontier Safeguards arrangement) or having Anthropic Human Review off. Those sessions are stateful, keeping transcripts until the customer removes them, and they fall outside HIPAA readiness and zero data retention (ZDR), apart from self-hosted use under Legacy ZDR. The product is Claude Managed Agents, at `/v1/agents`, `/v1/sessions` and `/v1/environments`, and the same eligibility holds for all its sub-features.